A finance manager at a logistics company is asked to approve AI scans of the firm's code for security flaws. Before saying yes, he wants to know whether this means buying another product.

For Claude Security, it does not. Claude Security is Anthropic's product that scans codebases for vulnerabilities and suggests patches for human review. Starting August 21, 2026, its scans ran on Claude Mythos 5, which Anthropic called its most capable model. Those scans are billed as standard token usage under the customer's existing plan, with no separate add-on, so his budget question concerns usage rather than a new purchase.

Two conditions applied at that date. Claude Security was offered to Claude Enterprise customers, so the company needs to be on that plan, and the product was in public beta.